**Checklist for the GitHub example agent, self-hosted?**

*About to try the example agent from the hosted "Accessing GitHub" guide on our self-hosted Claude Managed Agents server. What has to be permitted first? Short list, please.*

Two separate permissions:

1. **The Git host**, allowed in the server's settings. Any work in a Git repository on a self-hosted server needs this.
2. **`api.githubcopilot.com`**, added to the allowlist for MCP servers. That guide's example agent needs this entry in addition to the first.

The first is the general requirement for repository work, and the second belongs to this example agent. Granting one doesn't cover the other, so set up both before you start the session.